# Worked example: one valuation job, three supporting Managed Agents features

Priya is building a tool in which analysts request discounted cash flow (DCF) models. She uses outcomes in Claude Managed Agents, a beta feature that needs the `managed-agents-2026-04-01` beta header. An outcome describes the finished result, and the agent iterates against a rubric until it gets there. Three neighbouring features cover the rest of the job.

**Credentials.** Each analyst has credentials of their own. Priya handles authentication with vaults, which let her register per-user credentials at the moment she creates a session.

**Inputs.** An analyst supplies a spreadsheet of historical revenue. Managed Agents lets Priya upload the file and mount it in the sandbox, where it is available for reading and processing.

**Control.** The session event stream is her channel to the running session. Through it she can send events, stream responses, and interrupt or redirect the work midway. The event that starts the outcome is this one:

```json
{
  "type": "user.define_outcome",
  "description": "Build a DCF model for Costco in .xlsx",
  "rubric": { "type": "file", "file_id": "file_01..." },
  "max_iterations": 5
}
```

The event is echoed back with an `outcome_id` and a `processed_at` timestamp. From there, `agent.*` events show progress, and `span.outcome_evaluation_*` events show the grading loop. When the analyst thinks of an extra instruction, Priya forwards it as a `user.message` event. Such messages are optional, because the agent works toward the outcome on its own.

Once a `span.outcome_evaluation_end` event reports `satisfied`, the session transitions to `idle`. The agent writes its output files to `/mnt/session/outputs/` inside the sandbox, and Priya retrieves them through the Files API.